# Incident write-up: `/status` listed the CA file, yet Claude Code requests failed

**What happened.** An engineer set `NODE_EXTRA_CA_CERTS` so that Claude Code would trust the company's custom Certificate Authority (CA). In an interactive session, `/status` displayed the path in the **Additional CA cert(s)** row, and the engineer marked the setup as done. Requests then failed with certificate errors.

**The misreading.** That row reports the configured path and nothing more. Claude Code doesn't check that the file loaded before showing it, so a mistyped path appears there just as a good one does. Loading has to be confirmed in the debug log.

**Diagnosis.** The engineer restarted with debug logging and saw nothing extra on screen, because `claude --debug` writes to `~/.claude/debug/<session-id>.txt` and not to the terminal. The `--debug-file <path>` flag sends the output to a location of your choice. Where the CA confirmation should have been, the log held a failure line; such lines read `Failed to read` or `Failed to load` and state the reason.

**Resolution.** With the path corrected, the log showed the CA file loading, along with the client certificate and key for mutual TLS (mTLS):

```text
CA certs: Appended extra certificates from NODE_EXTRA_CA_CERTS (/etc/ssl/certs/corp-ca.pem)
mTLS: Loaded client certificate from CLAUDE_CODE_CLIENT_CERT
mTLS: Loaded client key from CLAUDE_CODE_CLIENT_KEY
```

**Related finding.** The team's SDK-started jobs used an `HTTPS_PROXY` value with no `http://`. They ran because Claude Code v2.1.327 or later lets some starts continue on such a value when neither standard input nor standard output is a terminal, as with an SDK, cron, or Claude Desktop. The team rewrote it as the full URL `http://proxy.example.com:8080`, the form to use even when `host:port` works in some sessions.